A hook that executes two times for a single event in Claude Code may be defined in two places at once. This is the state after you copy the `hooks` object from `.claude/settings.json` or `.claude/settings.local.json` into a plugin and leave the original in place. While a plugin's skills and agents are told apart by a prefix like `my-plugin:`, hooks carry no such prefix. Each firing of the event runs both the settings-file hook and its duplicate in the plugin's `hooks/hooks.json`.